**I have two scheduled runs on Claude Managed Agents. One closes stale tickets, the other builds a report and emails it. Both touch outside systems, so do they start the same way?**

They differ. A Managed Agents (beta) session or scheduled run whose work is changing records in outside systems, such as filing, escalating or closing tickets, kicks off with `user.message`. The report run produces an artifact, so it keeps an outcome, the rubric-graded revision loop started with `user.define_outcome`, even though it emails the report afterward. The same goes for a dataset or PR that later gets emailed or posted. When a single run both changes records and produces an artifact, the artifact decides, and it uses an outcome.